**Is it true that new engineers at Tribe AI ship code in their first week? That sounds quick for a company serving big enterprises.**

Yes, according to Tribe AI's CTO, Pooja Brown. In Anthropic's case study she said new engineers were producing code changes in less than five days. Tribe measured the time from joining to a first pull request (a proposed code change), and that figure used to be three to four months, even though the engineers it hires are extremely skilled. Brown attributed the delay to the meetings, conversations and shoulder-tapping needed to work out whether a change would produce the needed value. Her explanation for the improvement was that frontier models like Claude gave Tribe the tools and access to supply engineers with the right context.